# Meeting minutes: which Claude interface for the writing assistant launch

**Agenda item:** The team evaluated Claude using its existing OpenAI SDK code and Anthropic's OpenAI SDK compatibility layer, which routes such code to the Claude API after a few changes. The question was whether to launch on that layer.

**For staying.** Priya pointed out that the layer is a stable feature on the Claude API, and that Anthropic intends it to remain fully functional without breaking changes.

**Against staying.** Tomas answered that stable status does not change what the layer is for. It exists primarily to test and compare model capabilities, and it is not considered a long-term or production-ready solution for most use cases. Anthropic's priority is the reliability and effectiveness of the native Claude API.

**Feature needs reviewed.**

- The product plan includes prompt caching. The compatibility layer does not support it, and the native Claude API is required.
- The assistant switches editing modes by inserting a new `developer` message midway through a chat. The layer hoists all `system` and `developer` messages, from any position, and concatenates them into the top-level `system` field, so the switch loses its place in the conversation. The native Claude API offers mid-conversation system messages for this.
- PDF processing and citations are on next quarter's list. Both belong to the full feature set, along with thinking and prompt caching, that the native API gives access to.

**Decision.** The launch build calls the native Claude API. The OpenAI SDK scripts stay in use for side-by-side model comparisons.

**Action.** Tomas will port the mode switch to mid-conversation system messages.